**A helper that must know the checklist before it starts**

Jonas set up a separate reviewing helper in Claude Code for his team's web components. It needs the accessibility checklist from its first step, and he doesn't want that to depend on whether the checklist gets looked up.

The helper is a subagent, which runs its own loop in isolated context, and the checklist is a skill, a markdown file of instructions. Jonas lists the skill in the subagent's `skills` field. The full content of every skill listed there loads into the subagent's context at launch, rather than on demand as skills otherwise do by default.

The list doesn't limit what the subagent can reach. It can still discover and invoke project, user, and plugin skills that aren't listed, through the Skill tool.